The Lindo AI extension for Claude includes five tools for managing clients, assigning websites, generating magic login links and allocating credits. They are create_client, list_clients, assign_website, generate_magic_link and allocate_credits, the last five of the ten tools in its Claude marketplace listing. Lindo AI is a website builder platform for agencies, and the listing says these tasks can be done without leaving the conversation.